Stream, as an operation in Claude Managed Agents (beta), is classed as a read for rate-limiting purposes. It sits in the same group as retrieve and list, and that group is limited to 1,200 requests per minute for each organization. Opening a stream therefore falls under the read figure and not under the 300-per-minute figure that governs create endpoints. The organization's spend limits and usage-tier rate limits continue to apply alongside the read limit.